**Q: What happens in `/regulatory-legal:policy-redraft` when Claude can't confirm a rule is still in effect?**

A: This skill from Anthropic's claude-for-legal repository tells Claude to put a banner above the memo's work-product header:

```
⚠️ RULE STATUS UNVERIFIED — I could not confirm this rule is currently in force. Final rules are frequently stayed, enjoined, delayed, or rescinded after publication. Do not apply this redraft until you confirm the rule's status at the Federal Register docket or with outside counsel.
```

The warning also reaches into the marked-up policy text. Every effective or compliance date in the redraft is to be tagged `[effective date per published rule — status unverified]`, so the doubt appears next to each date as well as at the top of the memo.